**Q: I picked an exchange in the Tres upload flow and the lookup for its credential fields came back with nothing. That means Claude can connect it without any keys, correct?**

No, the skill does not read an empty result that way. In the TRES Finance plugin for Claude Code, the tres-wallets-upload skill uses the TRES MCP query `exchangeRequiredFields` to fetch the credential fields for the exchange you selected. When that query returns empty, Claude is told to inform you that the exchange may need manual setup and to link to the guide. The skill's Tres Finance Exchange Integration Guide is at https://help.tres.finance/article/integrating-your-exchange-accounts-with-tres-finance.